**Questions and answers on the design plugin's connectors**

*What is the design plugin?*
It is a plugin in Anthropic's knowledge-work-plugins repository on GitHub that helps with design critique, system management, UX writing, accessibility, research synthesis and developer handoff. Its connectors are MCP servers that link it to outside tools, and they are grouped by category in its CONNECTORS.md file.

*How many connector categories does it define?*
There are six. Each has a placeholder, a `~~` name that plugin files use for the tool connected in that category: `~~chat` for chat, `~~design tool` for the design tool, `~~knowledge base` for the knowledge base, `~~project tracker` for the project tracker, `~~user feedback` for user feedback and `~~product analytics` for product analytics.

*Which project trackers come with an included server?*
Under `~~project tracker`, the plugin includes MCP servers for Linear, Asana and Atlassian (Jira/Confluence).

*Are other project trackers named?*
Yes. Shortcut and ClickUp appear as other options for that category.

*Does every category have an included server?*
No. Five of the six do, and product analytics is the exception. Its column of included servers is empty.

*Which products are named for product analytics?*
The options listed for `~~product analytics` are Amplitude, Mixpanel, Heap and FullStory. A team that tracks work in Asana and measures usage in Mixpanel would find Asana among the plugin's included servers and Mixpanel only among the listed options.